The default Workspace in the Claude Console is excluded from the per-Workspace data retention setting that zero data retention (ZDR) organizations on the Claude API can use. Its retention is managed at the organization level instead. To turn on 30-day retention for a Workspace, an Admin, Owner, or Primary Owner works in a Workspace other than the default one, creating a new Workspace if needed.